**Headers accepted by List Sessions**

`anthropic-version`, `anthropic-beta` and `anthropic-workspace-id` are the three optional headers defined for List Sessions (`GET /v1/sessions`), the Claude API endpoint that lists Managed Agents sessions in beta. The version and workspace headers are strings. `anthropic-beta` is an array of beta names, and `managed-agents-2026-04-01` is one such name.

```bash
curl https://api.anthropic.com/v1/sessions \
    -H 'anthropic-version: 2026-10-21' \
    -H 'anthropic-beta: managed-agents-2026-04-01' \
    -H "Authorization: Bearer $ANTHROPIC_API_KEY"
```